`call.evaluatedPermission().equals(ask)` is the test for a paused tool call in the Anthropic Java SDK's beta Claude Managed Agents API, where `call` is a tool-use event from the session stream. The `ask` operand has to be an `Optional` wrapping `BetaManagedAgentsAgentEvaluatedPermission.ASK`; the bare enum value is the wrong thing to compare with. Defining it once ahead of the loop lets every tool branch reuse it.

```java
import com.anthropic.models.beta.sessions.events.BetaManagedAgentsAgentEvaluatedPermission;
import java.util.Optional;

var ask = Optional.of(BetaManagedAgentsAgentEvaluatedPermission.ASK);

var call = event.asAgentToolUse();
if (call.evaluatedPermission().equals(ask)) {
    // the call is waiting for allow or deny
}
```